**`agent.custom_tool_use`: the one event that runs client code**

`agent.custom_tool_use` is the only tool-use event that leads the Python reference client for Claude Managed Agents with async tools to execute a tool. For `agent.tool_use` and `agent.mcp_tool_use`, the client's whole job is to send a confirmation, and only when `evaluated_permission` is `ask`. A custom call with `allow` starts at once, one with `ask` goes through approval, and one with `deny` is left alone. The final branch catches any other value:

```python
elif is_custom and event.evaluated_permission != "deny":
    raise RuntimeError(f"Not running {event.id}: its permission is {event.evaluated_permission}")
```